A Claude agent's search tool has to return readable passages, so the chunk's wording is stored in Pinecone next to its vector. In the March 14, 2024 Claude Cookbook Python notebook on RAG (retrieval-augmented generation) agents with LangChain v1, that wording lives in the `text` metadata field, beside the paper's URL and title. For a record `x`, the metadata is `{"text": x["chunk"], "source": x["source"], "title": x["title"]}`. One paper yields multiple chunks, and each gets its own ID from `f"{x['doi']}-{x['chunk-id']}"`. A record with doi `2401.09350` and chunk-id 1 therefore becomes `2401.09350-1`.